Two engineers at a small fintech company review their first week on an agent project and notice that most of their code is repetitive plumbing. Very little of it expresses what the agent is supposed to do for a loan officer.

Strands Agents is an open source SDK (software development kit) for building and running agents with minimal code. Anthropic's financial services guide to building autonomous AI agents says it accelerates how financial teams build Claude-powered autonomous AI agents by eliminating boilerplate code and focusing on business logic. For the two engineers, building on Strands Agents means the routine scaffolding is removed from their work, and their time goes to the lending logic itself. The guide lists the SDK among the services and solutions that support agentic development on AWS.